The `type` and `id` fields label each enrollment in a response from List Academy Enrollments, a beta endpoint of the Claude API. The `type` is `academy_enrollment`, and the `id` is a tagged ID with the `acen_` prefix:

```json
"id": "acen_01HXYZABCDEFGH",
"type": "academy_enrollment"
```

Each enrollment shows a member's progress in one Claude Academy course. The endpoint needs an Admin API key with the `read:academy` scope and is restricted to Claude Enterprise organizations. Claude Platform (Claude Console) organizations and organizations with HIPAA readiness enabled cannot call it.